**Worked example: moving a wallet's sync start date on Polygon in TRES Finance**

A user of the TRES Finance plugin for Claude Code asks to start syncing one wallet on Polygon from 1 January 2025. The plugin's tres-settings-management skill, which manages settings through the TRES MCP GraphQL API, gives Claude five steps for this request.

First, Claude turns the wallet address into an internal account ID, the `id` that platform settings use to identify a wallet:

```graphql
internalAccount(identifier: "0x...")
```

Second, it reads the wallet's current `minLastSyncedAt`:

```graphql
platformSettings(platform: POLYGON, internalAccountId: {id})
```

If this query comes back with no results, nothing has failed. The skill describes empty results as normal: no custom overrides are stored, so defaults are in use, and Claude is told to explain that to the user.

Third, Claude shows the change, for example "Wallet {name} on POLYGON: minLastSyncedAt: 1970-01-01 → 2025-01-01". Fourth, it asks for approval. Fifth, once the user has agreed, it runs the mutation, shown here with the example date:

```graphql
setPlatformSettings(platform: POLYGON, internalAccountId: {id}, minLastSyncedAt: "2025-01-01T00:00:00+00:00")
```

Two errors in the skill's error table concern inputs used in this example. The message "does not exist for organization" means the internal account ID was not found in the organization; the remedy is to check the wallet address and resolve it again. A DateTime parse error means the date is in the wrong format. The value has to be ISO 8601 with a timezone, in the same shape as `"2025-01-01T00:00:00+00:00"`.